**`ENABLE_TOOL_SEARCH` in Claude Code**

`ENABLE_TOOL_SEARCH` is the Claude Code environment variable that controls MCP tool search, the feature that defers Model Context Protocol tools instead of loading them all upfront. It accepts these values:

- Unset or `true`: MCP tools are deferred, apart from certain cases that keep tool search off.
- `auto`: tool search turns on once tool definitions reach 10% of the context window.
- `auto:N`: the same behavior with a custom threshold, so `auto:5` means 5%.
- `false`: all tools load upfront.